# How to build a timeline of Claude Meetings assistant activity

The Claude Meetings assistant leaves several records in the Compliance API feed at `GET /v1/compliance/activities`. These steps arrange them into a readable history.

**1. Collect the records.** Filter `activity_types[]` to `meeting_assistant_started`, `meeting_assistant_updated` and `meeting_assistant_stopped`, and page until `has_more` is `false`.

**2. Group by run.** All three types have a required `meeting_assistant_id`. In Python, with the `data` items parsed into a list called `activities`:

```python
runs = {}
for a in activities:
    runs.setdefault(a["meeting_assistant_id"], []).append(a)
```

**3. Match records for the same meeting.** Use the optional `meeting_digest`, a keyed hash of the meeting's code or ID found on started and stopped records. Within one organization, every record that carries a digest for the same code or ID carries the same value. The meeting link is not available on the started record.

**4. Attach the notes location.** Read `claude_project_id` (for example "claude_proj_01HX...") to learn which Claude project the notes are written to. Avoid using it as the grouping key, since it is absent whenever the assistant had not been tied to a project, such as after a start that failed early.

**5. Label the middle events.** Each `meeting_assistant_updated` record has an `action`. The values `joined`, `join_failed` and `ended` cover entering and leaving. `paused` and `resumed` cover requests to pause or resume. `guest_trusted` and `guest_trust_removed` appear when the assistant was told whether to treat an external guest as a colleague. Handle `unspecified` too.

**6. Explain the exit.** Only an `ended` record sets `leave_cause`. Its values are `meeting_ended`, `meeting_idle`, `asked_to_leave`, `notice_not_posted`, `participants_not_verified`, `removed_by_host`, `service_ended`, `stop_requested` and `unspecified`.